**We're a Java shop on Amazon Bedrock. Is Claude's tool runner available to us, and is it out of beta anywhere?**

It's available on both counts. The tool runner, which automates the tool-calling loop with Claude, ships in seven Anthropic SDKs: Python, TypeScript, C#, Go, Java, PHP and Ruby. Amazon Bedrock is a supported platform, including bedrock-runtime.

It isn't out of beta on any platform. Beta status applies across the whole supported list:

- Claude API
- Amazon Bedrock
- Amazon Bedrock (bedrock-runtime)
- Claude Platform on AWS
- Claude Models on Google Cloud (Anthropic managed)
- Claude Models on Google Cloud (Google managed)
- Microsoft Foundry

Moving from Bedrock to the Claude API would therefore leave you on the same beta status.